The head of a lab's facilities team agrees to let Claude operate the equipment-booking desktop app on one condition: someone must be able to say no before anything happens on the screen. The Python developer on the project considers adding a pause to every action method she wrote.

One function covers them all. She is using the computer toolset, the beta class for computer use in Anthropic's SDKs, which in Python needs version 1.12.0 or later. When she creates the instance of her subclass, she passes a function called `confirm`. The SDK calls `confirm` before every action. If it returns `True`, the action runs. Any other return value refuses the action, and Claude is told that a person turned it down. A code path that returns nothing at all therefore counts as a refusal too.